**I've used structured outputs on Claude before. Is strict mode for tools a separate mechanism, or the same thing underneath?**

It shares the machinery. Structured outputs give you validated JSON responses, and strict tool use makes Claude's tool inputs follow your JSON Schema. For a tool with `strict: true`, the Claude API compiles the `input_schema` into a grammar using the same pipeline as structured outputs. In this Python tool definition, `input_schema` is the part that gets compiled:

```python
{
    "name": "search_hotels",
    "strict": True,
    "input_schema": {
        "type": "object",
        "properties": {"city": {"type": "string"}},
        "required": ["city"],
        "additionalProperties": False,
    },
}
```

The schema is then cached for up to 24 hours since last use. Type-safe parameters are guaranteed when the stop reason is `tool_use`.